**Q: Can Claude Cowork kick off the hiring intake automatically when a headcount gets approved?**

Use a scheduled task. In Claude Cowork, type `/schedule` in the prompt or open **Scheduled** in the sidebar. For example:

```
/schedule Weekdays at 9am, check Hiring for any new subfolder, run /recruiting-pipeline in each one, and save the intake transcript and finished role spec there.
```

The trigger is a new role folder under Hiring, found by the weekday 9am check, so each approved req needs its own subfolder. The task runs `/recruiting-pipeline`, the Human Resources plugin's intake skill, in every new subfolder and writes the intake transcript and finished spec to that role's folder. If you've customized the skill, your version starts the conversation.